The keys of `inputRequests`, the map of server-initiated requests in Model Context Protocol (MCP) proposal SEP-2322 (created 2026-02-03), are assigned by the server when it issues the requests. The client sends each response in the `inputResponses` map using the corresponding key. A request that the server files under `"github_login"` is therefore answered under `"github_login"`. SEP-2322 has Final status and is preserved as a historical record, with the current specification authoritative.